**`completions.create` after the 1.x upgrade**

`completions.create` stops working once a project installs the `anthropic` Python SDK 1.x, and so does code that uses the `HUMAN_PROMPT` or `AI_PROMPT` constants. Each such call site has to be ported to the Messages API of Claude Platform. The port is not purely mechanical, because the rewritten calls need a model. That choice belongs to the project's owner, so whoever performs the upgrade should state which model was picked for the ported calls.